**How much would switching on prompt caching save me in Claude Managed Agents?**

Claude Managed Agents already applies prompt caching itself, so the useful question is what that caching is worth. Anthropic estimated it by re-pricing the recorded token counts of a Claude Haiku 5.5 run on its internal 79-task set, charging every input token at the input price and leaving output tokens unchanged.

Priced that way, the same requests cost 1.7 times as much as the cached version with each session priced by itself. Against the token counts as actually recorded, the factor was 1.9, because five attempts of each task ran side by side and read each other's cache entries. Both factors compare two prices for identical requests, not two settings.